The tres-report-analyzer skill, found in the TRES Finance plugin for Claude Code, lists Cost Basis Stack, Cost Basis Inventory and Cost Basis Roll Forward as cost basis reports. For them it examines total cost basis and unrealized gains, and it picks out the lots with the largest unrealized losses as tax-loss harvesting candidates. The skill also looks at the age of lots, noting any very old ones, and at impairment amounts if applicable.